**Q: Checking my understanding: in `anthropic_beta_effective_spend_limits`, the `workspace` variant gives me just an ID for the workspace and nothing else, like a name. Right?**

That's right. In this data source of the Anthropic Terraform provider, the `workspace` variant has one attribute, `workspace_id`. It is a read-only string holding the tagged ID of the workspace the spend limit applies to, and the schema lists no name or other field beside it.

You'll find the variant in two places on each row of `items`: under `items.scope.workspace` and under `items.source.workspace`. Both define `workspace_id` with the same type and the same description.